Prompting is the fallback for the Claude API's beta advisor tool when `tool_choice` cannot force a call on a Messages API request. The advisor tool lets an executor model consult a higher-intelligence advisor model. The right prompt depends on the executor: Opus executors have their own guidance for increasing advisor calls, and other executors use the mid-conversation nudge, a short reminder sent as an extra user message when no advisor call has happened yet. Neither approach guarantees a call, so track how often your executor consults the advisor.